# Questions and answers: data handling and billing with Claude's thinking turned off

Turning off thinking means Claude replies with no reasoning step first. The answers below concern the Messages API endpoint `/v1/messages` used with the `thinking` parameter.

**Can the feature be used under zero data retention?**
Yes. It is eligible for zero data retention, although restrictions apply to Covered Models.

**Is it HIPAA eligible?**
It is. A related feature, thinking titles, is the exception. Titles lack HIPAA eligibility, and when a HIPAA-enabled organization includes the beta header `thinking-display-titles-2026-12-01`, the request fails with a 400 error.

**Does turning thinking off mid-conversation stop all thinking-related charges?**
No. Any thinking blocks kept from earlier turns are billed as input just as before. There is a second cost as well: changing `thinking.type` causes cached messages to miss.

**At what point should the setting be changed?**
Make the change between turns. Leave `thinking.type` alone while a tool loop is in progress, meaning while Claude is still calling tools and handling their results.

**Can effort be adjusted along the way too?**
That depends on the model. Effort, the setting that is lowered for faster or cheaper responses, still applies to text and tool calls when thinking is off. Several models turn off thinking only at `high` effort or below, and on these models effort cannot be changed partway through a conversation. Claude Haiku 5.5 and Claude Opus 5, which take `disabled`, have the `high` limit, as does Claude Sonnet 5.5, which takes `between_tools`.